**We're going from Claude Opus 5 to Claude Opus 5.6 in our C# backend and never set effort anywhere. The default is `high` on both, right?**

Only on the first one. Claude Opus 5 defaults to effort `high`, whereas Claude Opus 5.6 defaults to `medium`. Claude Sonnet 5.6 and Claude Opus 5.5 share that `medium` default.

The difference matters because effort is what controls thinking depth on Claude Opus 5.6, Claude Sonnet 5.6 and Claude Opus 5.5. In the Anthropic C# SDK the setting is `OutputConfig.Effort`. Thinking is always on for these three models, and both a thinking budget and `ThinkingConfigDisabled` return a 400. If you want to keep the level your Claude Opus 5 requests ran at, set `OutputConfig.Effort` to `high` explicitly after the switch.